Priya, a new operations analyst, opens one of the files in the Operations plugin from Anthropic's knowledge-work-plugins repository and finds an odd token with two tildes in front of it where she expected a product name. She wonders whether something failed to install.

Nothing is broken. The plugin's files use `~~category` as a placeholder for whatever tool the user connects in that category. A category is a type of tool, and the placeholder stands in for the particular product a team has chosen. When Priya reads `~~ITSM`, the placeholder for service management tools, it might mean ServiceNow, Zendesk, or any other service management tool with an MCP server. If her team has connected Zendesk, then `~~ITSM` refers to Zendesk for her. For a team that has connected ServiceNow, the same placeholder in the same file refers to ServiceNow.